Marcus scripts Claude Code to pull contact details out of conference sign-up notes for his sales team. He marks one output field as an email address and plans to drop his own check for malformed addresses, assuming that the tool now covers it.

He should keep that check. The `--json-schema` flag, used in Claude Code's non-interactive mode, accepts schemas containing the `format` keyword:

```json
"format": "email"
```

A schema with that keyword is valid, but Claude Code treats `format` only as an annotation and doesn't enforce it. Declaring the field as an email is therefore no guarantee that the value is one. The acceptance also depends on version: before Claude Code v2.1.205, any schema that used `format` was treated as invalid.